**Q: Okay, my `ZoomCCItem` is ready, with a channel and its ID filled in. What do I actually call now to get the Zoom Contact Center screen showing in my iOS app?**

Five steps remain in the service initialization pattern described by the Zoom plugin's contact-center iOS lifecycle reference in Anthropic's knowledge-work-plugins repository:

1. Get the service instance.
2. Set its delegate.
3. Call `initialize(with:)`.
4. Call `login()` where required.
5. Call `fetchUI` and push the view controller it returns.

Note the order: the delegate is set before `initialize(with:)`. The `login()` step carries a condition, since the reference says to call it "where required" rather than in every case. The screen itself comes from `fetchUI`, and your app is responsible for pushing the returned view controller.